**Q: My director wants a proper written update on our team, with the numbers and what might go wrong. Does Anthropic publish anything ready-made for that?**

Yes. Anthropic's GitHub repository anthropics/knowledge-work-plugins includes an Operations plugin, and one of its skills is status-report, which you invoke with the slash command `/status-report`. It generates a polished status report addressed to leadership or stakeholders. The report covers KPIs (the key metrics you track against targets), risks, and action items. The plugin's README lists the command as producing project updates, KPIs, risks, and action items for leadership. It works standalone if you supply the context and details yourself, and it can draw on more information when MCP connectors to your tools are set up.